**The `terminology` check**

`terminology` is one of the validation kinds in clinical-note-extract, Anthropic's skill in anthropics/healthcare for extracting variables from clinical notes. It takes one parameter, `via`, which is whatever identifier the user's connector answers to. In step 3, the validation pass, the extracted `value` is looked up against that connector and `{code, code_status, display}` is attached. The skill's example uses `icd10cm`:

```json
"primary_dx":  { "desc": "primary diagnosis as the clinician stated it",
                 "finding": true,
                 "check": {"kind": "terminology", "via": "icd10cm"} }
```